**Who notices when I push a new hook to everyone?**

*I want to add an org-wide hook to the `match: {}` policy on our Claude apps gateway. Who sees a prompt, and when?*

Every developer the policy matches sees the security approval dialog in their interactive Claude Code sessions. The same happens when you push any environment variable that triggers the dialog, such as a non-empty proxy or base-URL value, to a broad policy.

Timing depends on whether the developer has a session open. A running interactive session shows the dialog on its next hourly poll. Otherwise, it appears at the developer's next interactive startup. A developer who declines has that session exit, because Claude Code exits rather than applying the policy.